**Q: I'm new to the Anthropic Python SDK. What does a minimal request with prompt caching look like, and how do I see the token usage?**

Start with automatic caching, which takes one top-level `cache_control` argument on the Messages API call. This Python example uses Claude Opus 5.6:

```python
import anthropic

client = anthropic.Anthropic()

response = client.messages.create(
    model="claude-opus-5-6",
    max_tokens=1024,
    cache_control={"type": "ephemeral"},
    system="You are an AI assistant tasked with analyzing literary works.",
    messages=[
        {"role": "user", "content": "Analyze the major themes in 'Pride and Prejudice'."}
    ],
)
print(response.usage.model_dump_json())
```

`cache_control` sits beside `model` and `messages`, and its value is `{"type": "ephemeral"}`. The system caches content up to and including the last cacheable block and reuses it when a later request has the same prefix. The final line prints the response's token usage as JSON.